**I figured Claude Managed Agents sessions were an Opus-and-Sonnet thing. Are Fable, Mythos or Haiku from the 5 series allowed?**

All three are. The Claude Managed Agents session event stream (beta) works with these Claude 5-series models:

- **Fable:** `claude-fable-5`, `claude-fable-5-1`, `claude-fable-5-2`
- **Mythos:** `claude-mythos-5`, `claude-mythos-5-1`, `claude-mythos-5-2`
- **Opus:** `claude-opus-5`, `claude-opus-5-5`, `claude-opus-5-6`
- **Sonnet:** `claude-sonnet-5`, `claude-sonnet-5-5`, `claude-sonnet-5-6`
- **Haiku:** `claude-haiku-5-5`

The model `claude-mythos-preview` is supported too. Watch the version suffixes: Fable and Mythos use `-5-1` and `-5-2`, while Opus and Sonnet use `-5-5` and `-5-6`. Several Claude 4-series models, such as `claude-opus-4-8`, also work with the feature.